Two questions come up each time a platform onboards an end customer for Claude: how to determine whether this customer is eligible for Enterprise Frontier Safeguards (EFS), and how to serve them if they don't get it. The second question matters because access through a platform isn't open to everyone, so some customers will go without. Both answers are set by the customer eligibility rules for EFS.